**Three client tools, one caching checklist?**

*Reviewing a coding agent on the Claude API that has bash, text editor and memory enabled. Which of them needs its own prompt caching setup?*

None of them. Bash, text editor and memory are standard client tools, and the prompt cache gives none of the three special treatment. The ordinary rules for tool definitions cover them. Mark the final entry of your `tools` array, and every definition from the first tool through that entry is cached as one prefix:

```json
"cache_control": { "type": "ephemeral" }
```

The usual invalidation rule applies as well. The cache is layered `tools` → `system` → `messages`, so modifying a tool definition invalidates all three levels. Keep the definitions stable from one request to the next.